**Q: Our `/v1/agents` log line shows status `200` but also a `workspace` field. Good enough to continue with workload authorization grants?**

No. Before editing hosts for workload authorization grants (beta) on self-hosted Claude Managed Agents, you list agents through the API and find that call's `/v1/agents` `request` line in a server's `info`-level log. There are three outcomes:

- Status `200` and no `workspace` field: continue.
- No line, or a different status: fix the call or the log level, then try again.
- A `workspace` field: stop.

You're in the third case, where the standard steps can open other hosts. Follow the rules for `config.mcp.allowed_hostnames` in the documentation in your release's archive instead.